**Listing tool categories with `systemPrompt` or `system_prompt`**

The `systemPrompt` option of `query()` in the TypeScript Claude Agent SDK, named `system_prompt` in Python, can carry a section that lists your available tool categories. That section helps tool search, the feature that loads tool definitions on demand, because it gives the agent context about what kinds of tools it can search for. In TypeScript:

```typescript
options: {
  systemPrompt: {
    type: "preset",
    preset: "claude_code",
    append: "You can search for tools to interact with Slack, GitHub, and Jira."
  }
}
```